**How long does Claude's batch feature hold on to my data, and does the clock start when the job finishes?**

The clock starts when the batch is created, not when it finishes. The Message Batches API retains data for 29 days, and you can download a batch's results for 29 days after its creation. Past that point you can still view the batch itself, but its results are no longer available for download, so copy them into your own storage within that window.

Batches run asynchronously, which requires storing data. That storage requirement and the 29-day retention are why the Message Batches API is not eligible for zero data retention (ZDR).